**Sometimes I want to ask Claude a throwaway question inside a project without it remembering the conversation. Can I do that for just one chat?**

You can. Start a new chat, open the "+" menu, and turn off "Memory" before you send your first message. The timing is the condition to watch: the switch has to be off before that first message goes out.

This works for a single chat whether it's inside or outside a project. For a chat in a Claude project, the effect runs both ways. The chat adds nothing to the project's memory, and it also doesn't use the project's memory, so don't count on Claude recalling what it remembered from earlier project chats.